An observability engineer sends Claude Code telemetry to a backend that nests dotted keys. Her pipeline already masks the field holding users' prompts, and after an upgrade she spots a second field carrying the same text.

That field is `prompt_text`. Claude Code 2.1.287 added it to the OpenTelemetry `user_prompt` event as a copy of `prompt`, intended for backends that nest dotted keys like hers. The changelog links the addition to anthropics/claude-code#70763.

Because `prompt_text` duplicates `prompt`, the release carries an instruction with it: "drop or mask it wherever you drop or mask `prompt`". She therefore finds each rule in her pipeline that removes or hides `prompt` on the `user_prompt` event and applies the same treatment to `prompt_text`.